`conformance`, `fields_missing` and `restatement_requested` are three required fields on the supplier bid record in the claude-for-manufacturing plugin. `conformance` is either `conforming` or `off_format`. `fields_missing` names every mandated field the supplier did not supply, and it is present and empty only for a conforming bid. `restatement_requested` becomes true once a restatement request has been drafted for the buyer to send, which means drafted, not sent.